**Recording Conflicts and Retrieving Them: Two Modes Compared**

The internal-investigation skill in the employment-legal plugin (Anthropic's claude-for-legal GitHub repository) handles conflicting evidence at two points. Mode 2, "Add data," captures conflicts as material arrives. Mode 3, "Query the log," reports them when the attorney asks.

| | Mode 2: Add data | Mode 3: Query the log |
|---|---|---|
| Command | `/employment-legal:investigation-add` | `/employment-legal:investigation-query` |
| Role with conflicts | Flags the contradiction and the entry it conflicts with | Surfaces all recorded links |
| Relationship to the log | Appends entries | Reads the full log before answering |

**On the way in.** A document whose language contradicts an account already logged is surfaced, which means it becomes a log entry. A separate test surfaces litigation-sensitive language: discriminatory terms, threats, discussions of protected characteristics or activities, and financial irregularities that match the allegation pattern. Entries in `log.yaml` carry two linking fields and a rating:

```yaml
  significance: [high / medium / background]
  contradicts_entry: [entry_id or null]
  corroborates_entry: [entry_id or null]
```

**On the way out.** Besides its command, Mode 3 responds to any question phrased against the investigation. It covers factual, conflict, coverage, strength and Upjohn queries, and two of these report on conflicts.

A conflict query brings up every `contradicts_entry` link. For each one, Claude is told to state what the conflict is, identify the entries in tension, and describe whatever documentary evidence bears on it, if any exists.

A strength query is organized differently. It proceeds through the investigation's issues one at a time and, for each, identifies the entries of highest significance, any documentary corroboration, and any conflicts that remain unresolved. The conflict query is therefore arranged around disagreements, while the strength query is arranged around issues.